Quick Probes is step 6 of the Meeting SDK 5-Minute Preflight Runbook, included in the partner-built Zoom plugin in Anthropic's knowledge-work-plugins repository. It lists three conditions that a Zoom Meeting SDK app should meet. The signature endpoint returns JSON with a non-empty signature. The join call returns actionable SDK errors and not generic 404 HTML. The browser console shows no obvious mixed-content or CORS blocks.